**Q: Where are the built-in agent tools in the Python SDK, and is the set fixed? I need to add one and remove the shell.**

The set is an ordinary list, so you can change it freely. In the Anthropic Python SDK, `anthropic.lib.tools.agent_toolset` holds the standard `agent_toolset_20260401` implementations (`bash`, `read`, `write`, `edit`, `glob`, `grep`) used to run a managed agent's tools in a self-hosted environment. The same module holds `AgentToolContext`, which manages the workdir and skills. Passing such a context as `env`, `beta_agent_toolset_20260401(env)` returns a plain `list[BetaAsyncFunctionTool]`:

```python
from anthropic.lib.tools import beta_async_tool
from anthropic.lib.tools.agent_toolset import beta_agent_toolset_20260401


@beta_async_tool
async def deploy(target: str) -> str:
    ...


tools = [*beta_agent_toolset_20260401(env), deploy]
tools = [t for t in beta_agent_toolset_20260401(env) if t.name != "bash"]
```

The first assignment adds a custom tool, and the second drops `bash`.